**Q: I define my Claude Managed Agents in files and push them with `ant apply`. Where does the multiagent config go?**

Put it in the YAML frontmatter of the agent file. The `multiagent` block there is the same block you would pass to `client.beta.agents.create()` in the Python or TypeScript SDK. To turn on dynamic workflows, which let the agent write a workflow and start a run of many agents, the frontmatter contains:

```yaml
multiagent:
  type: multiagent_20261001
  workflows:
    type: enabled
```

Workflows default to enabled on the `multiagent_20261001` type, but write the setting out anyway. The agent's system prompt should also carry a line that says when to start a run. Managed Agents is in beta.